Suppose Anthropic's first attempt to connect to your Inference hooks endpoint fails. It tries exactly once more, after a 100ms delay, within the same timeout budget and with the same signature. Once your server has responded, no retry happens. To avoid treating that second attempt as separate work, your AI security server (the service that returns verdicts for a Claude Enterprise organization) needs an identifier that stays fixed across the retry yet differs between deliveries. The `webhook-id` header does that, and the body repeats it as `request_id`, so deduplicate on it.